When an API key and an access token are both present in the environment, the Claude SDK and the `ant` CLI send the API key and ignore the token. This precedence matters for Claude Admin API membership work in a Claude Console organization, where inviting people and adding, changing, or removing members is done with an access token that has the `org:admin` scope. Exporting the token alone is not enough if a key is still set. Clear `ANTHROPIC_API_KEY` first, and place the token in `ANTHROPIC_AUTH_TOKEN`:

```bash
unset ANTHROPIC_API_KEY
export ANTHROPIC_AUTH_TOKEN=$(ant auth print-credentials \
  --profile admin --access-token)
```

The export assumes an earlier sign-in with `ant auth login --profile admin --admin`.